The agent behind a museum's audio-guide app is supposed to look over visitor feedback each evening. Its developer has picked the agent, the environment and the time, and left the list of opening events empty on the assumption that the timer is enough.

A Claude Managed Agents scheduled deployment needs something to kick off each run. Its `initial_events` field must contain at least one starting event, which is either a `user.message` or a `user.define_outcome`. A minimal valid value looks like this:

```json
"initial_events": [
  {"type": "user.message", "content": [{"type": "text", "text": "Look over today's visitor feedback."}]}
]
```

A deployment's `initial_events` also accepts `system.message`, an event type that a session's `initial_events` does not accept. One of the two starting events is still required alongside it. Scheduled deployments are a beta feature and require the `managed-agents-2026-04-01` header.